Six setups are left after a quick screening for a farm-equipment parts finder on the Claude API, and the developer plans to crown whichever looked fastest on the small sample.

In a latency sweep of model, effort and thinking, the configurations (combinations of those three) that survive the quick first pass get the full eval first. More than one may then be carried forward:

- the best configuration within the cost limit per task;
- the best at no more than today's cost, where that is a different one;
- every configuration tied with either.

Configurations are tied when the test chosen for a difference in seconds can't separate them. The parts finder's other speed changes are later tried in combinations on each configuration carried forward, because a change measured on one model is only an estimate on another.